# How to branch on a stop when Resumable Messages is enabled

Turning on Resumable Messages, a Claude Platform beta that uses the header `resumption-2026-10-08`, changes which instructions govern a stop. Where another feature prescribes its own steps for the same stop, the Resumable Messages rules replace them. A handler can follow this order.

**1. Read the stop reason.** Besides `max_tokens` and `pause_turn`, expect `server_timeout`. The server timeout is how long the API works on one request, and reaching it normally yields HTTP 200 with `stop_reason: "server_timeout"`, sometimes before the timeout value has passed.

**2. Check for a missing token.** At any of those three stops, a response without a resumption token has a `resumption` field of type `unavailable` inside `stop_details`. The names vary by SDK language:

| Language | Object | Field |
|---|---|---|
| Java, PHP | `stopDetails` | `resumption` |
| C#, Go | `StopDetails` | `Resumption` |
| API field names | `stop_details` | `resumption` |

Send these responses down a separate path, since there is no token to resume with.

**3. Resume when a token is present.** A `server_timeout` stop with a token is resumed in the same way as a `max_tokens` stop, so one code path can serve both.

**4. Be careful with thinking settings on that path.** The resuming request is permitted to change `thinking.block_binding`, yet the change can alter the blocks that Claude sees. For a token from a `max_tokens` or server timeout stop, an altered set of blocks produces `resumption_request_changed`.

**5. Keep the error handler.** A `timeout_error` response is still possible, though only when the request has no new output or the API can't stop it cleanly.